Noor juggles a dozen cloud sessions of Claude Code, each tied to a feature branch. She had opened one in VS Code in the morning without continuing it there, and by afternoon the cloud copy had newer messages. She also lost time scrolling to find the session for a given branch.

Three VS Code additions in Claude Code 2.1.359 (January 5, 2027) suit her day. A "teleport again" link gets the latest messages of a cloud session you opened but haven't continued locally, so Noor clicks it to catch up on the morning's session. The Cloud list gained search by branch, which lets her look up a session by its branch. The same list gained an "Open on claude.ai" button. The "teleport again" link is for sessions not yet continued locally.